**Setup added a new certificate authority to our Claude Enterprise MCP tunnel after the stored one was lost. I figured I'd clear out the old CA first, then move over. Right order?**

No, revocation comes last. Moving to the certificate authority (CA) that setup added goes in this sequence:

1. Serve the new certificate.
2. Check the new CA, first by comparing its fingerprint and then by testing the tunnel with a tool call.
3. Revoke the old CA and the setup token.

Revoking early is risky because requests fail immediately on any install that still uses a revoked CA, until an Owner adds it again or you replace it. On a research preview tunnel, these steps require release 3.0.0 or later.